**Q: Is there a single API call that shows every plugin marketplace in our Claude Enterprise org, including the ones employees made for themselves?**

Yes. The Claude API's List Plugin Marketplaces endpoint, `GET /v1/organizations/plugin_marketplaces`, does this. A plugin marketplace is the container that Plugins live in, and the endpoint covers both kinds: the marketplaces the organization owns and the personal marketplaces that belong to individual members. Results are ordered newest first.

```bash
curl https://api.anthropic.com/v1/organizations/plugin_marketplaces \
    -H 'anthropic-version: 2026-10-21' \
    -H "Authorization: Bearer $ANTHROPIC_API_KEY"
```

The endpoint belongs to the Plugins API, which only Claude Enterprise organizations without HIPAA readiness enabled can use. Results are paginated, so follow `next_page` to collect the full set. Anthropic's own catalog never appears in the list.